**Seeing both `bedrock-mantle` and `bedrock-runtime` mentioned for Claude. Typo, or two things?**

They are two things. Amazon Bedrock, the partner-operated platform for using Claude on AWS, has two documented Claude integrations, and their names differ by a single preposition:

| Integration name | Identifier |
| --- | --- |
| Claude in Amazon Bedrock | `bedrock-mantle` |
| Claude on Amazon Bedrock | `bedrock-runtime` |

"In" goes with `bedrock-mantle`, and "on" goes with `bedrock-runtime`. When you look up instructions for Bedrock, confirm by the identifier which integration they describe. Neither should be confused with Claude Platform on AWS, a separate platform that also runs on AWS but is operated by Anthropic.